Before a contract renewal meeting, Tomás, an account manager at a logistics company, needs to reconstruct a year of dealings with one customer. The proposals are scattered over several shared document sites, the negotiation happened in long email chains, and the rest is in past meetings and team chats.

The Microsoft 365 plugin for Claude, which connects SharePoint, OneDrive, Outlook and Teams, covers each of these. Its marketplace listing names three kinds of work. A user can search and analyze documents across sites and libraries, which is where Tomás would look for the proposals. A user can review email threads and communications, which suits the negotiation history. A user can also extract insights from calendar and chat data, which covers the meetings and conversations.

Tomás adds the plugin with "Add to Claude" on the listing, connects his Microsoft account, and asks about the customer from within Claude.